A new teammate has been asked to find every adjustable setting in a Mac computer-use demo before adapting it, and he expects to grep through dozens of files for scattered constants.

In the computer-use-best-practices quickstart, part of Anthropic's claude-quickstarts repository, one file is enough. All tunable knobs live on the `Config` dataclass in `constants.py`. The active instance of that dataclass is `constants.cfg`, and the rest of the codebase reads settings from it in this form:

```
cfg.<field>
```

The reason for the design is to have one source of truth for configuration. To learn what can be tuned, he opens `constants.py` and reads the fields of `Config`, which carry comments. They range from feature toggles such as `enable_browser_use_tools` to numeric tunables such as retry counts, JPEG quality and viewport size.